Priya, a backend engineer at a small logistics company, has built an internet-hosted server that lets Claude look up shipment status. Her colleagues already use it, and she now wants people outside the company to find it from inside Claude instead of being sent a URL by email.

What she has is a remote MCP server, a server on the internet that provides tools and data to Claude, and the place to list it is Claude's Connectors Directory. Submissions go through the developer portal, and the route is short:

1. Open the portal at claude.ai/directory/manage.
2. Select **Submit new**.
3. Choose **MCP connector**.

Priya's account must be on a paid Claude plan to submit. The **MCP connector** choice is for servers like hers; an author with a plugin follows the separate plugin submission process.